A logistics company lets staff ask Claude about shipments through an internal MCP server that sits behind the firewall. One morning the lookups fail, and the platform engineer can't tell whether to blame the network link, the TLS setup, or the shipment service itself.

For an MCP tunnel in Claude Enterprise, a few commands separate those causes. Run them on each install of the tunnel stack, which includes a tunnel client and a proxy, and they show whether a failure comes from the connection, the certificate, or your MCP server. The tunnel client's log shows whether Anthropic accepted the connect token, and the proxy's log shows TLS handshake failures and your server's response status.

On a research preview tunnel in claude.ai, these checks apply only on release 3.0.0 or later.